A self-hosted Agent Proxy, in public beta and dependent on Claude Tag, receives the requests of runners and their sessions in a Claude Code self-hosted environment. It checks those requests with Anthropic, forwards API calls to Anthropic, and forwards allowed requests to the hosts that sessions call. The optional orchestrator, which starts runners, takes a different path and polls Anthropic directly. Self-hosted environments run cloud sessions on your infrastructure and are an off-by-default public beta on Team and Enterprise plans.